A research software developer wrapped her lab's sample-lookup tool in a `.bat` file and tried to hook it up to the Claude Science desktop app on Windows. It wouldn't launch.

On Windows, a custom connector that runs a local command must start with `npx`, `node`, `python`, or the full path of a program. Connectors launched through `npm` or through a `.cmd`, `.bat`, or `.ps1` file aren't supported. Her fix was to drop the wrapper and start the tool with `python` or its program's full path.

Two other Windows differences mattered to her: Claude runs shell commands with PowerShell, and the **Model endpoints** section of **Settings** > **Compute** (NVIDIA BioNeMo NIM) isn't available.

The standalone app has closed, and Claude Science is now in Claude. Access ended on December 16, 2026 (January 8, 2027 for Enterprise).